**`claude plugin init`**

`claude plugin init` is a Claude Code shell command that scaffolds a starter plugin in your personal skills directory:

```bash
claude plugin init my-tool
```

It creates `~/.claude/skills/my-tool/` holding a manifest, `.claude-plugin/plugin.json`, and a root `SKILL.md`. The output reads `✔ Created plugin "my-tool" at ~/.claude/skills/my-tool`, then `It will auto-load next session as my-tool@skills-dir. Run /reload-plugins to load it now.` Auto-loading applies unless your administrator has blocked skills-directory plugins, the name for plugins that live under `~/.claude/skills/`.